Hannah's trip-planning script runs one lookup, sends the result back and prints whatever returns. Sometimes what returns is another request for data, and her user never gets a plan.

Multi-turn tool use in the Claude API needs a loop. A `stop_reason` of `"tool_use"` means that Claude is requesting tools, so the code runs them, sends a follow-up request and repeats until Claude stops asking. The history starts with the original user message. In the Anthropic Python SDK with Claude Sonnet 5.5, where `response` is the first reply and `weather` is her own function:

```python
full_conversation = [user_message]
while response.stop_reason == "tool_use":
    full_conversation.append({"role": "assistant", "content": response.content})
    tool_results = []
    for block in (b for b in response.content if b.type == "tool_use"):
        tool_results.append({
            "type": "tool_result",
            "tool_use_id": block.id,
            "content": json.dumps(weather(block.input["location"])),
        })
    full_conversation.append({"role": "user", "content": tool_results})
    response = client.messages.create(
        model="claude-sonnet-5-5",
        max_tokens=16000,
        thinking={"type": "adaptive", "display": "summarized"},
        output_config={"effort": "xhigh"},
        tools=tools,
        messages=full_conversation,
    )
```

Each follow-up request keeps the same thinking configuration and `tools` as the first.